**`cma-dispatcher`**

`cma-dispatcher` is the single pod that holds the environment key in a self-hosted sandbox deployment for Claude Managed Agents on Kubernetes. It polls the environment's work queue and gives each session a sandbox pod of its own. It then hands that pod a work secret over TLS; the work secret embeds a short-lived session token. The environment key stays with the dispatcher, and a sandbox pod never sees it.